# How to keep working when Claude Code reports 529 overload

When Claude Code shows `API Error: Repeated 529 Overloaded errors`, the API has temporarily run out of capacity for everyone. Claude Code made several automatic retries before giving up. Your plan isn't the cause: a 529 is a different thing from your usage limit, and your quota isn't charged for it.

1. **Look for a capacity notice.** Open status.claude.com, or the provider status page that the error message names.
2. **Wait if the work can wait.** Send the request again in a few minutes.
3. **Change models if it can't.** Capacity is tracked separately for each model, so switching is a way to continue. Run this command and pick a different model:

```text
/model
```

## When Claude Code suggests the switch itself

If one model is under particularly high load, Claude Code prompts you to move, with wording like this:

```text
Opus is experiencing high load, please use /model to switch to Sonnet
```

On Fable models, the message names Fable in place of Opus.

## In the Claude Desktop app

Sessions that the Claude Desktop app runs, such as the Code tab or Cowork, word the prompt differently:

```text
Opus is experiencing high load. Switch to Sonnet.
```

This version makes no mention of `/model`. Choose the other model from the app's model picker and carry on.